Failed items from a wedding-venue marketplace's bulk Claude job all land in one spreadsheet, which an engineer examines row by row. Some rows need only a second attempt while others never succeed unchanged, and the team wants code to separate them.

Message Batches API results carry enough detail for that. An `"expired"` request is resubmitted. An `"errored"` request depends on its error type: `"invalid_request_error"` is a validation error that must be fixed before retrying, and any other type is a server error that is safe to retry.

```python
# client is an anthropic.Anthropic() client; message_batch came from create
resend, needs_fix = [], []
for result in client.messages.batches.results(message_batch.id):
    if result.result.type == "expired":
        resend.append(result.custom_id)
    elif result.result.type == "errored":
        api_error = result.result.error.error
        if api_error.type == "invalid_request_error":
            needs_fix.append(result.custom_id)
        else:
            resend.append(result.custom_id)
```

In the Anthropic Python SDK the error object is nested twice, at `result.result.error.error`, and the `type` to test is the one on that inner object.